`browser.toolset_name` in Python, spelled `browser.toolsetName` in TypeScript, is the value a manual loop compares against to pick out a browser driver's calls. The driver is your subclass in the beta browser toolset of the Anthropic SDKs. A block in `response.content` counts as one of its calls when the block's type is `tool_use` and the block's `toolset_name` equals that value. The field on the block keeps its underscore in both languages.

```python
calls = [
    block
    for block in response.content
    if block.type == "tool_use" and block.toolset_name == browser.toolset_name
]
```